**Change request: prepare an Azure Key Vault to hold a Claude encryption key**

**Summary.** The vault will store a customer-managed encryption key (CMEK) that Anthropic uses for our Claude organization. This request covers vault settings only.

**Region.** `eastus2`. For Claude CMEK, vaults in `eastus2` or `northcentralus` give the lowest latency.

**Change 1: purge protection.** The vault's `enablePurgeProtection` property currently reads `null`. Claude CMEK requires `true`, and a vault showing `false` or `null` must have protection turned on before anything else proceeds.

**Change 2: logging.** Add a diagnostic setting for the `AuditEvent` log category ahead of setup. Without it, nothing Anthropic does with the key leaves an audit trail.

**Rollback.** None for change 1. Once purge protection is on, it can't be switched off, so approvers are accepting a permanent setting.

**Acceptance test.** Run this in the Azure CLI or Cloud Shell:

```bash
az keyvault show --name <your-vault-name> \
  --query "{sku:properties.sku.name, rbac:properties.enableRbacAuthorization, purge:properties.enablePurgeProtection, pub:properties.publicNetworkAccess, net:properties.networkAcls.defaultAction, ipRules:properties.networkAcls.ipRules, uri:properties.vaultUri, tenantId:properties.tenantId}"
```

The change passes when:

* `rbac` and `purge` are both `true`.
* `pub` is `"Enabled"`, since private endpoints aren't supported.
* `net` is `"Allow"`, or it is `"Deny"` and `ipRules` contains Anthropic's outbound IP addresses.
* `sku` is `"premium"` if the key will be AES. A `"standard"` vault supports only software-protected RSA keys.

**Closing note.** Copy `uri` (the vault URI) and `tenantId` from the output into the ticket. The person who adds the key in Claude needs both, along with the key name.